# Configuration review: a gateway rule for Claude for Government tenant restrictions

A tenant restriction limits which Claude for Government tenants are reachable from a network, using an allowlist header that the secure web gateway injects. This change request describes the proposed rule in plain terms:

```text
Action: append header
Name:   anthropic-allowed-tenant-ids
Value:  umb_00000000-0000-4000-8000-000000000000, AAAAAAAA-AAAA-4AAA-8AAA-AAAAAAAAAAAA
```

**Action: must change.** The gateway has to remove any `Anthropic-Allowed-Tenant-Ids` header that came from the client and then set a single one of its own. Appending skips the removal. Normal traffic keeps working, so the mistake is easy to overlook, but a client that sends its own value can reach the server with both values. Depending on how the appliance merges them, that client either bypasses the restriction or sees its requests fail. Most secure web gateway products offer a "set" or "overwrite" action that removes and replaces in one step. Use it in place of "append" or "add".

**Second ID: must change.** The UUID in a tenant ID has to be lowercase, and uppercase or mixed-case values are rejected as invalid. The missing `umb_` prefix is acceptable because the prefix is optional.

**Name: fine.** Header names are not case-sensitive, so the all-lowercase spelling works.

**Space after the comma: fine.** IDs are separated by commas, and whitespace around each one is ignored.

The corrected rule:

```text
Action: overwrite header
Name:   Anthropic-Allowed-Tenant-Ids
Value:  umb_00000000-0000-4000-8000-000000000000, umb_aaaaaaaa-aaaa-4aaa-8aaa-aaaaaaaaaaaa
```